Tomás maintains a shared HTTP client for a company that reaches Claude through several providers. He is adding a call that registers end customers with Anthropic, and he is about to build separate version and opt-in header logic for each provider.

The call is Create User Profile (`POST /v1/user_profiles`), a beta endpoint of the Claude API. Anthropic's curl examples for it use the same version header on the direct Claude API, on Claude Platform on AWS and on Google Cloud (Anthropic managed), and none of the three sends an `anthropic-beta` header:

```bash
-H 'Content-Type: application/json' \
-H 'anthropic-version: 2026-10-21'
```

The endpoint lists `anthropic-beta` as optional. Tomás can share these two headers and the JSON body across all three platforms, varying the URL and authentication, plus the `anthropic-workspace-id` header that the AWS example sends.